**`managedMcpServers` in SSH remote sessions**

`managedMcpServers` has two distinct sides in a Claude Desktop SSH remote session. On the remote host, it arrives as the Claude Code managed setting that stops the session from loading MCP (Model Context Protocol) servers that users define in Claude Code's own configuration on that host. The managed servers themselves are handled differently: the session reaches them from the user's device, not from the host.